A site reliability engineer has moved an internal service to a new hostname. Before telling the team the move is finished, she wants to see which destinations a stored secret is filled in for.

The `anthropic_beta_vault_credential` data source in the Anthropic Terraform provider (public beta) reads a credential stored in a vault, and its `auth.environment_variable.networking` attribute describes the outbound hosts the secret value is substituted on. It has two nested attributes. `unrestricted` has no fields. `limited` has one field, `allowed_hosts`, a List of String naming the destination hosts of the outbound requests that the credential's secret is substituted into.

```hcl
output "allowed_hosts" {
  value = data.anthropic_beta_vault_credential.service.auth.environment_variable.networking.limited.allowed_hosts
}
```

She compares the new hostname with that list. An entry matches the request host exactly, and an entry such as `*.example.com` matches subdomains but not `example.com` itself.